**When admin console settings don't reach gateway sessions**

Settings configured as server-managed settings in the claude.ai admin console never arrive in a Claude Code session signed in through a self-hosted Claude apps gateway, since such sessions don't fetch them. The fix is to deliver them from the gateway itself. One trap applies when copying them over: if `forceLoginMethod` or `forceLoginOrgUUID` comes along, some signed-in sessions exit at startup. With those two omitted, the settings go in the gateway's `managed` block.